A pull request lands on a senior developer's desk at a ticketing company. It changes the function that creates the service's database client, and he is unsure whether the pool and timeout values make sense. The company's services use MongoDB Atlas and are written in more than one language.

For this review, the relevant part of the MongoDB Atlas (Managed MCP) plugin for Claude is the `mongodb-connection` skill. It optimizes MongoDB client connection configuration, and its description names three aspects: pools, timeouts, and patterns. The skill applies to any supported driver language, so it is not tied to just one of the company's services, provided each language is a supported one. The description also says to use the skill when working on, updating, or reviewing functions that instantiate the client, which matches the pull request he has open.